**What "Only people invited" means for a Claude project**

*What exactly does "Only people invited" lock down? Just the chats, or the project's knowledge too?*

It covers everything in the project. On Claude Team and Enterprise plans, "Only people invited" is the setting that makes a project private, and by default you, its creator, are the sole user with access. Chats, project knowledge, and artifacts are all out of reach for other members of your organization unless they are explicitly invited. Inviting someone shares the project and its knowledge base with them, while your chats still remain private unless you choose to share them.